When a Claude Messages API request differs from its predecessor and loses the prompt cache, `usage.cache_read_input_tokens` falls to a low value or zero. Cache diagnostics, given the earlier response's `id` as `previous_message_id`, names what moved so the developer can repair that part. Reordered tools produce `tools_changed`, a swapped model produces `model_changed`, an altered system prompt produces `system_changed`, and edited history produces `messages_changed`. These are the `*_changed` values of `cache_miss_reason.type`, and the reported one identifies the cause to address.